Raising a group's spend cap in Claude Enterprise lifts the limit for every member, including those already well within it. When only an outlier needs more room, such as an analyst whose heavy data analysis job in Claude Code runs each month, the better fit is a limit set for that one person, known as a per-member override. It works for exceptions only. Once such exceptions keep accumulating, the affected members should get a group of their own.